Committing credentials to git, using HTTP instead of HTTPS and forgetting to document setup are three mistakes to avoid when a Claude Code plugin bundles a Model Context Protocol (MCP) server. The related good habits are to connect over HTTPS or WSS and to write down which environment variables are required. An address such as `http://mcp.example.com/sse` is marked as wrong. These rules belong to the mcp-integration skill of the plugin-dev plugin.